On the monitoring dashboard of a ski resort's Ruby trip planner, database queries and weather lookups show up as neat bars, yet the calls to Claude are a blank gap. The team considers writing a logging wrapper around every call.

The Anthropic Ruby SDK supports OpenTelemetry tracing, which fills that gap without per-call wrappers. The condition is that the application registers an OpenTelemetry tracer provider. Once it has, the SDK emits a span, a trace record of one operation, for each request that it sends to the Claude API.

The work for the resort's team is therefore in application setup: register the tracer provider, then send the resulting spans to their observability platform. Anthropic's guide "Set up OpenTelemetry with the Anthropic SDK" covers that second step.